**Fable main models and their advisors**

A Fable main model in Claude Code accepts only another Fable model as its advisor, the second model Claude consults for guidance during a task. Fable 5 accepts Fable 5.2, Fable 5.1 or Fable 5. Fable 5.1 accepts Fable 5.2 or Fable 5.1. Fable 5.2 accepts only Fable 5.2. Claude Code doesn't apply an Opus or Sonnet advisor when Fable is the main model. Fable models require Fable access, Fable 5.1 needs v2.1.257 or later, and Fable 5.2 needs v2.1.321 or later. The advisor tool is deprecated.